A reviewer needs to know if the sequence of amendments rests on an inference that might be wrong. When Claude has inferred the order without confirmation and remains unsure about part of it, the output should open with a note naming the particular document in doubt and inviting the user to confirm if it affects the review. No note is called for where the order is clear. Anthropic's claude-for-legal repository sets this out in the commercial-legal plugin's amendment-history skill.